**The list file returns 404: go back to the procedure**

Downloading the file of the Enterprise Frontier Safeguards (EFS) eligibility list can fail with a 404 error. Claude Platform sends this case to its documented API procedures, one for downloading the list and one for marking each eligible end customer. Those procedures are also the answer when a list request or a marking request returns 400, 429 or 503. A 404 on the request for the newest list version is a separate case, with its own checks on credential, approval and terms.